Before writing any application code, Noor, a solutions engineer at a platform Anthropic has approved for this endpoint, wants to see from her terminal which versions of Anthropic's list are published.

One curl command against the Claude API's beta List Eligibility Lists endpoint does it:

```bash
curl -G https://api.anthropic.com/v1/user_profiles/eligibility_lists \
    -H 'anthropic-version: 2026-10-21' \
    -H 'anthropic-beta: platform-efs-attestation-2026-11-05' \
    -H "Authorization: Bearer $ANTHROPIC_API_KEY" \
    -d 'policy=policy'
```

The endpoint is a GET, and the `-G` flag makes curl send the `-d` value as a query parameter. Her API key travels as a bearer token from `$ANTHROPIC_API_KEY`. In `policy=policy`, the second word is a placeholder: she swaps in the policy attestation key that names her eligibility list, such as `efs_edc_20261119`, because a value naming no list returns no versions.